`ant auth print-credentials --env` prints the `ant` CLI's Claude API credential in .env format. It sets `ANTHROPIC_AUTH_TOKEN`, plus `ANTHROPIC_BASE_URL` if the profile has one. The lines are bare `KEY=value` pairs with no `export`, so `set -a` is needed to export them automatically to child processes, such as a Python script whose SDK picks up the token.

```sh
set -a; eval "$(ant auth print-credentials --env)"; set +a
python my_script.py
```